A dev container running Claude Code does not have to reach the whole internet. Claude Code needs its inference domains and its authentication domains, while the connections it makes for telemetry and error reporting are optional and may be switched off. Allowing outbound traffic only to the domains in use is called restricting network egress, and it is one of the configuration options for Claude Code dev containers.